When a model configuration solves zero examples, cost per success and seconds per success have no passes to divide by. The example `run_cell` function in the eval-audit-and-sweep skill's `sweep.md`, from Anthropic's "Picking the Right Model" workshop, reports infinity in that case:

```python
"cost_per_success": cost / passes if passes else float("inf"),
"secs_per_success": secs / passes if passes else float("inf"),
```

Three other metrics come back alongside these, all based on the example count `n`. `pass_rate` is `passes / n`, `cost_per_task` is `cost / n`, and `p50_latency` takes the middle entry of the sorted per-example durations with `sorted(lats)[n // 2]`.